It is a mistake to project the saving from one effort reduction onto the next when budgeting a cheaper Claude deployment. A further step down returns a smaller saving than the previous one did, while results vary more. Both trends work against continuing: less is gained and the outcome is less steady. An eval-driven cost-reduction search describes this by saying that effort savings saturate stepwise. It is an expected shape seen on representative benchmark evals, which each team re-measures with its own eval and model.